The `request-id` header from the response goes into any support request about a thinking error on the Claude API. Pair it with the complete error message, not an excerpt. For a missing signature, for instance, that means sending all of `messages.{i}.content.{j}.thinking.signature: Field required` as you received it, together with the header's value from that same response.